**In which folder does the agent save its finished files during an outcome? Same everywhere, I assume?**

The folder is `/mnt/session/outputs/`, but it isn't present everywhere. In Claude Managed Agents (beta), when you define an outcome such as "Build a DCF model for Costco in .xlsx", the agent writes the deliverable, here the workbook, into that directory. Once the session is idle, you fetch it through the Files API with `scope_id=session.id`.

Self-hosted sandboxes are the exception: they have no `/mnt/session/outputs/` directory. Code, task descriptions or rubric criteria that name that path won't carry over to a self-hosted sandbox, so check where the session runs before relying on it.